Whether an Anthropic Workspace has been archived can be checked in Terraform through one value: it holds an RFC 3339 datetime string once the Workspace is archived and is `null` when it is not. In the Anthropic Terraform provider's `anthropic_beta_workspace` data source, that value is `archived_at`. The creation time, also in RFC 3339 form, is found in `created_at`, while the hex code for the Workspace's color in the Anthropic Console is found in `display_color`.